The equity research initiation report template belongs to the initiating-coverage skill, part of the equity-research vertical plugin in Anthropic's anthropics/financial-services GitHub repository. Its trading comparables figure, titled "Comparable Companies Analysis", must be built in two parts, a rule the template flags as "CRITICAL FORMAT". Part 1 holds individual company data, with a row for each peer and a row for the company being covered. Part 2 is a statistical summary of those figures.